**The provider's attribute condition requires the subject prefix shown above** is a confirmation checkbox in Claude Tag's **Connect a Google Cloud identity** dialog. The **Connect identity** button stays disabled until it is selected. The attribute condition is the rule by which the Google Cloud provider decides which tokens to accept. Select the checkbox only if that condition pins `assertion.sub` to one or more full subjects under the **Subject prefix**, or at minimum pins `assertion.sub` to the **Subject prefix** itself (or `attribute.org`, if mapped, to the organization ID). The prefix is `wimse://identity.anthropic.com/org/<your organization ID>/agent/`.